Three people share one workstation in a crop science lab, and the lab manager wants the next sequencing analysis kept within bounds. First she needs to know what the machine has to offer.

The troubleshooting reference of the nextflow-development skill, in Anthropic's bio-research plugin (knowledge-work-plugins repository), covers both halves under resource management for nf-core pipelines. Three commands report what is available:

```bash
# CPUs
nproc

# Memory
free -h

# Disk
df -h .
```

`nproc` shows the CPU count, `free -h` shows memory, and `df -h .` shows disk space for the current directory. To set limits, the reference shows three flags together:

```bash
--max_cpus 8 --max_memory '32.GB' --max_time '24.h'
```

That example caps the limits at 8 CPUs, 32 GB of memory and 24 hours. She adjusts the values after reading the output of the three checks.